**Q: So here's my situation. I tried to repoint one of our Claude API federation issuers at a big, widely used shared platform, and the update was rejected even though the URL is spelled correctly. What could be blocking it?**

Check the federation rules under that issuer. The beta Update Federation Issuer endpoint, `POST /v1/organizations/federation_issuers/{federation_issuer_id}`, rejects a change of `issuer_url` (the value matched against the JWT `iss` claim) to a well-known shared platform while any live rule under the issuer would not constrain tenant identity. A single such rule is enough to block the change. The restriction holds only as long as a live rule of that kind exists, so make sure every live rule under the issuer constrains tenant identity, then send the `issuer_url` update again.